A vending machine operator cancelled a stalled restock order that its agent had placed through a custom tool. The developer had two worries: would route planning stop as well, and could the snacks be ordered twice?

In Claude Managed Agents with async tools (beta, header `managed-agents-2026-04-01`), the first worry is unfounded. When a client ends a custom tool call with a `user.custom_tool_result` event whose `is_error` is `true`, the error goes to the script that made the call, and the agent's other scripts continue.

The second worry is real. The agent might call the tool again after the call is ended, so a repeated call has to be safe. The operator's code can, for instance, look for an existing order for that machine and day before it places a new one.